Before Friday, a second-year law student in a housing clinic has to confirm a tenant's appointment and ask him to bring in his lease and rent receipts. Notes left by last year's students mention an older letter-writing skill, and she isn't sure it still applies.

It doesn't. In the legal-clinic plugin of Anthropic's claude-for-legal repository, `plain-language-letters` is deprecated, having been split in two during the v2 rebuild. Routine correspondence, meaning appointment confirmations, document requests and brief "we filed it" updates, moved to the skill in `skills/client-letter/`. Both of her tasks fall in that group, so she invokes it with the type of letter:

```
/client-letter [type]
```

What comes back is a draft for her own analysis and for attorney review, as with every output of the plugin.